Jonas holds the built-in **Admin** role in his company's Claude organization. A teammate asks him to set up a bundle of credentials so Claude can use an internal tool from Slack, and he finds he can't.

Nothing is broken. The built-in **Admin** role doesn't include the **Claude Tag Admin** permission, which is what lets a non-Owner administer Claude Tag, Claude's Slack app. Creating bundles and binding them to scopes needs an Owner or a Claude Tag admin.

With the **Admin** role, Jonas can take the actions open to any channel member, in channels he belongs to. He can write channel memory, create, list, or disable scheduled jobs, and remove Claude with `/remove` unless the Slack admin restricts it. To do more, he asks an Owner, who on the Enterprise plan can delegate many controls through the **Claude Tag Admin** permission.